An IT administrator at an advisory firm sees a message saying no connectors are installed, even though she watched an advisor pull live portfolio figures in the same session minutes earlier. She wonders whether something broke.

According to the `/pre-meeting` skill in Anthropic's Claude for Financial Advisors plugin, this can simply happen. The `ListConnectors` tool can answer "No installed connectors found" in a session with several live, working connectors, and in some clients it renders a user-facing card instead of returning data at all. For that reason the skill lets `ListConnectors` explain a gap but never establish one. An empty result is treated as unknown, never as "nothing is connected". The deciding check is whether a system's tools sit in Claude's tool list or come back from a `ToolSearch` by the system's name.